# Decision guide: people and pipelines in a Claude Console organization

A Claude Console organization has human members, who arrive by invite, and service accounts, which are non-human members for CI jobs and backend services. The calls below belong to the Admin API under `client.beta.organization` in the Python SDK (`anthropic>=1.1.0`).

**A CI pipeline needs access without a stored secret.** Use a service account with workload identity federation. The CI provider is registered as a federation issuer, and a rule maps its OIDC tokens to the account. An Admin API key covers neither service accounts nor federation, so manage service accounts with the `org:admin` OAuth credential.

**You need to know where a service account has access.** List its memberships and separate the granted roles from the automatic one:

```python
for m in client.beta.organization.service_accounts.workspaces.list(service_account.id):
    kind = "implicit" if m.implicit else "explicit"
    print(m.workspace_id, m.workspace_role, kind)
```

Expect an implicit `workspace_user` row for the default workspace, which every service account has regardless of its explicit roles. Allow a moment before trusting the output if a grant was made seconds earlier, since it may not be listed yet.

**An invited person should no longer join.** Check the invite's state first:

```python
if client.beta.organization.invites.retrieve(invite.id).status == "pending":
    client.beta.organization.invites.delete(invite.id)
```

**The person already accepted.** The invite is the wrong object to act on: `invites.delete()` answers with a 400 because they are now a member. Offboard them from the organization with `users.remove()`.